Microsoft 365 Copilot customers can work with Claude AI models directly within Excel and PowerPoint. Anthropic stated this in its announcement of Claude for Microsoft 365, as an option in addition to its own add-ins for Excel, PowerPoint, Word and Outlook. The two apps named for Microsoft 365 Copilot customers were Excel and PowerPoint.